**What the computer use reference implementation is made of**

Anthropic's reference implementation for Claude's computer use consists of a Docker container running Firefox, together with code that can simulate keypresses and mouse movements. When Claude sends a tool use request for a computer action, the server executes the corresponding action inside this containerized environment, for example by clicking a button or typing text.